Any spare storage bucket will do, assumes a developer at an energy-bill-analysis company who is preparing to offer Anthropic's safeguards program to utility customers. The product's requests to Claude will carry a user profile ID, and the team expects to see safety output for them.

The bucket has a requirement to meet. For Enterprise Frontier Safeguards (EFS) on Claude Platform, a company connects a bucket that can receive both Transcripts and Safety Cases. Transcripts are readable copies of prompts and responses. Without such a bucket, the company gets no Safety Cases for requests that carry a user profile ID, which describes this product's traffic.

The developer should confirm that the chosen bucket can receive both before connecting it through the Claude Console or the Admin API. A company whose customers all hold their own key and bucket skips this connection step.